Review, edit or regenerate: these are the three choices a user has before an AI-written reply reaches colleagues in a public Slack thread. They exist because the reply is first prepared as a private draft, and it is shared with the team only after the user has had the chance to check it. Anthropic built this private drafting step into Claude in Slack, its Slack workspace integration announced on October 1, 2025.